**Reviewing flagged cases and extending safeguards to customers**

Under Enterprise Frontier Safeguards, which provides Zero Data Retention to eligible organizations using Claude's most capable models, the organization's own team reviews what automated safety monitoring flags. Its tools can retrieve the list of cases, read the flagged messages and submit the team's reply by means of the Safety Cases API. A company that has been approved may also make the same safeguards available to its eligible customers, through Enterprise Frontier Safeguards for customer traffic.